**Delete Organization Webhook Endpoint**

Delete Organization Webhook Endpoint is the removal operation in the Claude API's beta organization Webhooks API. It deletes an organization webhook endpoint, chosen by the ID placed in the path as `{webhook_endpoint_id}`.

```
DELETE /v1/organizations/webhooks/{webhook_endpoint_id}
```

That path is shared with two other operations: `GET` on it retrieves the endpoint and `POST` on it updates the endpoint. The `DELETE` method is what selects deletion.